When a person asks Claude how to merge, combine or join PDFs, the Basic Docs plugin has a component intended for that request. It covers the page basicdocs.app/merge-pdf, where, as the plugin's Claude marketplace listing describes it, files are never uploaded and are joined in the browser in whatever order the person picks. The component's name is `basicdocs-merge-pdf`.